A C# application that wants Claude's reply as a sequence of events needs the streaming entry point of the Claude API C# SDK. Build the request as a `MessageCreateParams`, then loop with `await foreach` over events typed as `RawMessageStreamEvent`. The call that produces those events is `client.Messages.CreateStreaming`.

```csharp
var parameters = new MessageCreateParams
{
    Model = "claude-opus-5-6",
    MaxTokens = 64000,
    Messages = [new UserMessageParam { Content = "Write a haiku" }]
};

await foreach (RawMessageStreamEvent e in client.Messages.CreateStreaming(parameters))
{
    // handle e
}
```